**`run_until_finished` in the Anthropic Ruby SDK**

`runner.run_until_finished` is called on a tool runner, the beta helper that automates Claude's tool-use loop and is created with `client.beta.messages.tool_runner(...)`. Its return value is all of the messages, not only the final one. `GetWeather` and `CalculateSum` below are `Anthropic::BaseTool` subclasses defined earlier in the program.

```ruby
client = Anthropic::Client.new
runner = client.beta.messages.tool_runner(
  model: Anthropic::Model::CLAUDE_OPUS_5_6,
  max_tokens: 1024,
  tools: [GetWeather.new, CalculateSum.new],
  messages: [{role: "user", content: "What's 15 + 27?"}]
)

all_messages = runner.run_until_finished
```